**Briefing: operational gaps in the pod-per-session Agent SDK example**

*Subject:* the Tier 3 Kubernetes hosting example for the Claude Agent SDK in Anthropic's claude-cookbooks repository, where a gateway gives each session an isolated agent pod. Its README lists what the example leaves out. Four of those areas concern operations and security.

**State and scale.** Durable session storage is not provided. Transcripts are written to `/data` on the pod's ephemeral filesystem, so once a pod is reaped, the next message on that `session_id` gets a fresh pod with no history. Gateway autoscaling and multi-region routing are absent too.

**Network exfiltration.** A Kubernetes NetworkPolicy blocks outbound traffic from agent pods except to the egress proxy on port 443 and to DNS on port 53. There is no DNS-level egress control: port 53 remains open to any resolver so that node-local DNS caches keep working. The cost is that DNS tunneling remains a residual exfiltration channel. Clusters that talk to kube-dns/CoreDNS directly can tighten the rule, and a note in `manifests/network-policy.yaml` shows how.

**Privileges.** The gateway, Redis and nginx are supporting services that run as their stock images' default users, which are root. The README explains that "the hardening budget went to the agent pods, which are the ones running model-driven code." Before production, it says, those three services should be locked down to the organization's own baseline.

**Visibility.** Observability stops at what `OTEL_EXPORTER_OTLP_ENDPOINT` gives for free. The example supplies nothing beyond that.